**Let members add plugin marketplaces** and **Let members add their own plugins** are two Claude for Government settings that control whether members can add plugins of their own, in addition to those that administrators deliver. Both are off by default. Any plugin that a member adds is separate from the administrator-added ones, and it does not show up on the **Plugins** card in the admin portal.